**Moving Claude Science results to another folder**

If the results folder chosen during remote control setup no longer suits you, pick a new or empty one that isn't inside any data folder. The sandbox must be on for the switch to work. Where a terminal on the machine still holds the Claude Science connection, stop it with Ctrl+C. Then run the following there, replacing the path:

```bash
~/.local/bin/claude update && ~/.local/bin/claude remote-control --only-plugins claude-science --config claude-science.work_folder=/path/to/folder
```

The value being set is `claude-science.work_folder`.